**Q: Who actually makes the Brand Voice plugin for Claude? I found it in one of Anthropic's GitHub repos, so I assume Anthropic wrote it.**

Tribe AI (tribe.ai) made it. Brand Voice is a Tribe AI plugin for Claude Cowork, and its README says it was built as a Cowork launch partner. The confusion is understandable, because the files sit in Anthropic's GitHub repository anthropics/knowledge-work-plugins. Within that repository the plugin has its own folder, `partner-built/brand-voice`. The repository collects plugins that turn Claude into a specialist for a role, team and company, and Brand Voice is the one Tribe AI built for turning a company's brand materials into guidelines that AI-generated content is checked against.